Two graded deliverables, such as a dataset followed by a report, can come from one Claude Managed Agents (beta) session if they run in sequence. Each is an outcome with its own rubric, and only one can be active. The session keeps its history, so the dataset work remains part of it when the report begins. The client waits for a `span.outcome_evaluation_end` event reporting `satisfied`, `failed`, `interrupted` or `max_iterations_reached` for the dataset, and only then sends the report's `user.define_outcome`.